**Five configurations, four comparisons**

An experiment with several arms is easiest to read as pairs that differ in one respect. Anthropic's elapsed-time study ran five arms of Claude Opus 5.5 on the Claude API, each with default adaptive thinking, production safety classifiers on, streaming, and `max_tokens` set to 128,000. "Time-aware" means given a time-matters sentence and an elapsed-time clock.

- A: single agent, `medium` effort (the model's default)
- B: single agent, `low` effort
- C: single agent, `medium`, time-aware
- D: team (a lead able to start helpers), `medium`
- E: team, `medium`, time-aware

**A to B isolates effort.** The benchmarks are DRACO (deep research), HLE (Humanity's Last Exam) and an internal physics set.

| | DRACO | HLE | Physics |
| --- | --- | --- | --- |
| B's score below A | 13.3 | 3.4 | 14.0 |
| B's typical time saved | 84% | 30% | 47% |
| C's score above B | 9.2 | 2.5 | 11.0 |

**B to C sets the two speed levers side by side.** The last table row shows C's score advantage. The price was time: C's typical task ran 1.2 to 3.2 times as long as B's across the three benchmarks. Lowering effort saved more time and cost than time awareness did, and gave up more score.

**A to D isolates the team setup.** D completed the typical DRACO task in roughly half of A's time and scored 3.3 points lower (95% interval 2.1 to 4.6 lower).

**D to E adds time awareness to the team.** E took 17% less time at 20% lower cost on the typical DRACO task and scored 1.6 points lower (95% interval 0.3 to 2.8 lower). On HLE, typical time moved no more than 3%, and the score did not clearly change.